**Q: I've been logging my `budget_tokens` setting as "reasoning tokens used" for Claude Opus 4.5. A reviewer says that's wrong. Is it?**

Your reviewer is right. In extended thinking, the deprecated mode where `thinking.type` is `"enabled"`, `budget_tokens` is only the target that you requested, and Claude Opus 4.5 can stop well below it. The real figure comes back in the Messages API response. Read `usage.output_tokens_details.thinking_tokens` and log that field. Comparing it with the budget you set shows how much of the allowance was used, which helps when you adjust the budget for later requests.